**Cleaning up after Anthropic's access is gone**

Deleting leftover Sealed Safety Data is your job once Anthropic no longer has access to your Amazon S3 bucket, because it stays until you remove it. Transcripts and Safety Cases behave differently: lifecycle rules continue to expire them unless you alter those rules. For a bucket used with Enterprise Frontier Safeguards (EFS), a Claude beta feature, the step that ends the access is taking away the bucket's IAM roles, through whichever tool made them, or by deleting them directly if you built them with your own tooling.